**String values in the Plugins API are open sets**

String values returned by the Claude Enterprise Plugins API might gain new members at any time. This applies to component types, `reach`, scan fields, a marketplace's `source`, and error codes. A client that meets a value it does not recognize should treat it like any unknown string rather than failing, so today's known values should not be coded as a complete list.